**There seem to be three different usage APIs from Anthropic. Our organization lives in Claude Console and I hold a key starting with `sk-ant-admin01-`. Which of the three will answer me?**

Two of them will. That prefix marks an Admin API key, and a Claude Console (Claude Platform) organization can use it, or another Admin API credential, with both of these:

- the Usage and Cost Analytics API, which is in beta
- the Usage and Cost API, which is legacy

The third option, the legacy cost and usage endpoints of the Claude Enterprise Analytics API, is not available to Console organizations. It serves Claude Enterprise (claude.ai) organizations. Between your two choices, the beta Analytics API is the one recommended for new integrations.